**Uploading data from an MCP server as a file (Python)**

Suppose a Model Context Protocol (MCP) server exposes a JSON document as a resource, and you want to upload it as a file through the Anthropic Python SDK. Two calls do it: fetch the resource with `read_resource` on your initialized MCP session, then hand it to the async client's `files.upload`. The conversion between the two is done by `mcp_resource_to_file`.

```py
from anthropic import AsyncAnthropic
from anthropic.lib.tools.mcp import mcp_resource_to_file

client = AsyncAnthropic()

resource = await mcp_client.read_resource(uri="file:///path/to/data.json")
uploaded = await client.files.upload(file=mcp_resource_to_file(resource))
```

Install the extra with `pip install anthropic[mcp]` on Python 3.10 or later before importing it.